`Get` and `ResultsStreaming` on `client.Messages.Batches` each take three arguments in the Anthropic Go SDK: the context, the batch ID and a params struct. The struct is required even when it is empty, and each method has its own type. A call to Claude's Message Batches API with only the context and the ID is wrong.

```go
batch, err := client.Messages.Batches.Get(ctx, id, anthropic.MessageBatchGetParams{})
if err != nil {
    log.Fatal(err)
}
stream := client.Messages.Batches.ResultsStreaming(ctx, batch.ID, anthropic.MessageBatchResultsParams{})
defer stream.Close()
```